**Why a gateway session compacts at a guessed size in Claude Code**

Auto-compaction in Claude Code needs a context window to aim for, so an unknown model ID such as `my-gateway-opus` gets an assumed window. Claude Code reports the assumption with a message that begins `Claude Code doesn't recognize the model "my-gateway-opus", so it assumes a context window of 1m tokens.` Compare that figure with the model's true window. A correct figure needs no action, while a wrong one calls for giving Claude Code the real size. After the ID becomes recognized, or your supplied window is in use, new sessions on that ID start without this unrecognized-model warning.